**Q: I run a small shop and I already know who my ideal customer is. Does the lead-finder skill just take my description and search from that?**

No. The lead-finder skill, part of Anthropic's Small Business plugin in the GitHub repository anthropics/knowledge-work-plugins, builds its Ideal Customer Profile (a short description of what the business's best customers have in common) from customers who already pay. It does not start from the owner's description. The skill's reference guide explains the choice this way: "Owners describe aspiration; the data describes reality, and the two are usually different in an important way." Your view still counts, because the finished profile is shown back to you for correction. The main exception is a business with fewer than about ten customers, where the profile is built from the owner's judgment instead.